**Giving Claude in Slack access beyond Slack**

A team that adds Claude to a Slack channel gets, out of the box, an agent that reads and posts in the channels it was added to and runs keyword searches across public channels. It cannot yet reach an issue tracker, a data warehouse or any other outside system. Opening that access takes an Owner or a Claude Tag admin, who adds Claude Tag connectors. The scope of each connector is the admin's choice, so one connector might work in all channels while another works in just one.